**Enterprise IP allowlist: other accounts and remote users**

A block by the Claude Enterprise IP allowlist (beta) doesn't prevent sign-in. The affected user can still sign in and work in other organizations or in a personal account. Access to the restricted organization depends on the network: phones on mobile data, home Wi-Fi, and laptops that are off the VPN remain blocked until they connect through a network on the list.